**Files API and Skills API compared with Managed Agents endpoints**

The Files API and the Skills API on Claude Platform are out of beta, and requests to them need no `anthropic-beta` header. Claude Managed Agents endpoints differ: they are still in beta and require that header. A Files or Skills request still needs what every endpoint needs, namely an API key (in `x-api-key` or as `Authorization: Bearer <key>`) and an `anthropic-version` header such as `2026-10-21`.

```
x-api-key: <key>
anthropic-version: 2026-10-21
```